Midway through a long refactoring session, Dmitri turns off two plugins in Claude Code and closes the panel. He expects them to be gone, but he sees a warning and the changes haven't taken effect.

Normally there is no extra step. When you close Claude Code's `/plugin` panel with pending changes that you made in it, Claude Code runs `/reload-plugins` for you, which applies them to the session.

Dmitri hit the exception. If the reload would invalidate the prompt cache, Claude Code warns and leaves the changes pending instead of applying them. The decision is then his. He can leave them pending, or, if he wants the two plugins off right now and accepts invalidating the cache, he can apply the changes anyway by running this in the session:

```text
/reload-plugins --force
```